**Version and beta headers for Claude Tag's Get Bundle Credential call?**

Two optional headers are accepted: `anthropic-version`, which is a string, and `anthropic-beta`, which is an array of AnthropicBeta values. The endpoint, `GET /v1/organizations/claude_tag/bundles/{bundle_id}/credentials/{credential_id}`, belongs to the Claude API's beta Claude Tag organization API and fetches one credential (a secret held for an outside service) from a Bundle, without returning the secret.

Anthropic's example request for this endpoint sends both headers with these values:

```
anthropic-version: 2026-10-21
anthropic-beta: experimental-claude-tag-2026-10-21
```

The beta value ends in the same date as the version value, `2026-10-21`. The example also sends an `Authorization: Bearer` header that carries the API key.